**When two companies' terms apply to one deployment**

Model calls from a self-hosted Claude Managed Agents server can involve terms from both Anthropic and Microsoft. Anthropic's data use terms cover what the server sends to the model and what the model returns, and picking one hosting option over the other doesn't change that. Microsoft's terms are added for your use of its platform. This is the situation when the server's inference provider is Microsoft Foundry, which has two hosting options.